An initialized Promptfoo configuration comes with the summarization guide in Anthropic's claude-cookbooks repository: the file `promptfooconfig.yaml` already exists in `capabilities/summarization/evaluation`. Since the configuration is there from the start, someone setting up this evaluation has no initialization step to perform. The command that is unnecessary for this example is:

```
npx promptfoo@latest init
```